**Which Java builder method fits the credential you hold**

The type of credential decides how you hand it to the Anthropic Java SDK when you authenticate to the Claude API in code. Holding a Developer API key means calling `apiKey()` on the client builder. An access token, for instance one issued through Workload Identity Federation, belongs in `authToken()`:

```java
import com.anthropic.client.AnthropicClient;
import com.anthropic.client.okhttp.AnthropicOkHttpClient;

AnthropicClient client = AnthropicOkHttpClient.builder()
    .authToken("my-access-token")
    .build();
```